After running a security check on a brewery's keg-return agent, the developer reopens the agent's configuration and finds it identical to before. He wonders whether the check failed.

It worked as designed. This subcommand of the `claude-api` skill bundled with Claude Code compares a Claude Managed Agents (beta) agent with the guide "Secure your Managed Agents deployment", and it applies no fixes:

```text
/claude-api managed-agents-secure
```

Its output is a report with three kinds of content. One is each setting to change, paired with its recommended value. Another is the set of questions that only he can answer. The last is a list of what the skill did not read, which shows him where the review stopped.

His next steps are manual: apply the recommended values that he accepts, answer the open questions himself, and look over the unread items separately.